**Saving sign-in settings on a new laptop**

A data scientist has a fresh laptop, the AWS CLI installed, and a note from her admin listing an account, a role, a sign-in address and a Region. She wants her terminal to remember these so she can call Claude in Amazon Bedrock.

An AWS CLI profile, a named set of saved sign-in settings, does this:

```bash
aws configure sso
```

She answers the prompts:

1. Session name: any short name, such as `my-sso`.
2. Start URL: the one her admin gave.
3. Region that hosts IAM Identity Center (AWS's sign-in service): also from the admin.
4. Registration scopes: `sso:account:access`.

She signs in through the browser, following the printed instructions if it doesn't open, then picks the account and role. For the first-reply setup, she enters `us-east-1` as the profile's Region, `json` as the output format, and `default` as the profile name. The CLI uses the `default` profile when a command names none.